Bug reports that come up in team chat can be turned into pull requests by Claude Code, for organizations on a Team or Enterprise plan. Someone posts the report in Slack, addresses it to Claude, and receives a pull request in return. The way to address it, and so hand the task to Claude Code, is to mention `@Claude` along with the report.